**DNS authentication and HTTP authentication**

DNS authentication and HTTP authentication let a publisher prove control of a domain to the MCP Registry, which lists Model Context Protocol servers and is in preview. With either method, a server named `com.example/weather` proves control of `example.com`. The Registry does not, however, check that the server's remote URL is on `example.com`.